**Q: Porting a Bun-compiled TypeScript Agent SDK app from macOS to Windows. Just swap the package name in the binary import?**

Swap the package name and also the subpath. On Windows the embedded Claude Code binary's subpath is `claude.exe`, where the macOS import ends in `claude`. For Windows on x64:

```typescript
import binPath from "@anthropic-ai/claude-agent-sdk-win32-x64/claude.exe" with { type: "file" };
import { extractFromBunfs } from "@anthropic-ai/claude-agent-sdk/extract";

const cliPath = extractFromBunfs(binPath);
```

Pass `cliPath` to the TypeScript Agent SDK's `pathToClaudeCodeExecutable` option as you did on macOS. An executable made with `bun build --compile` embeds only one platform's binary, so the package in this import must match your `--target`. If you're building on a non-Windows machine, install the non-matching platform package first, as cross-compiling requires.